**Finding an unlisted skill, and getting a whole manifest**

A host that knows only a URI such as `skill://code-review/SKILL.md` can fetch the skill's entry from an MCP server even when the server's listing is empty or partial. When a listing does span several pages, no skill's file manifest is divided between them, and each entry arrives in one piece. The MCP Skills extension guarantees both by requiring servers to support direct lookup (`skills/get`) apart from listing and by defining skill entries as atomic.